**Q: What's the `currency-watch.md` file in Anthropic's privacy-legal plugin for?**

It is the Privacy Currency Watch, a reference file at `references/currency-watch.md` in the privacy-legal plugin (the Privacy Counsel Plugin) of Anthropic's claude-for-legal GitHub repository. The file lists the areas of privacy law most likely to have moved since model training, so that an effective date, threshold or obligation gets verified before anyone relies on it. Its entries cover COPPA, comprehensive US state privacy laws, cross-border transfers, FTC enforcement trends and DSAR response timelines. The file records that it was last verified on 2026-05-10, and it says of itself that it goes stale and should be updated when someone notices drift.